Attaching roles to an RBAC (role-based access control) Group happens in the admin settings, and the API behind the Anthropic Terraform provider's group listing exposes those attachments as read-only. A configuration that needs to see which RBAC Role IDs a group has can read them from the `anthropic_beta_rbac_groups` data source of this public beta provider, where each item carries them as a List of String named `role_ids`.